**Where `/path` resolves in Claude Code permission rules**

A `/path` pattern in a Claude Code `Read` or `Edit` rule anchors at a directory that depends on where the rule is defined:

- Project settings (`.claude/settings.json`), local settings (`.claude/settings.local.json`), CLI flags and session rules: `<primary working directory>/path`.
- User settings (`~/.claude/settings.json`): `~/.claude/path`.
- A file passed with `--settings <file>`: `<directory of file>/path`.

When a rule is added through `/permissions`, it resolves according to the settings file it is saved to.